**File access, skill, and plugin events in Claude Cowork**

File access events in Claude Cowork's OpenTelemetry monitoring (Team and Enterprise plans) record the folders users connect to a session, and skill and plugin events record which skills and plugins Claude uses. Both gain detail when content capture, set with the `otlpContentCapture` device policy, includes tool details. File paths that Claude reads, modifies, or otherwise touches, including files accessed through MCPs, appear only then. Without tool details, skills and plugins that don't come from Anthropic are listed under a placeholder name.